The person who automates reports for a marketing agency needs one staff search to serve two audiences, colleagues who read the results and scripts that parse them. The example search tool in Anthropic's mcp-builder Python guide, in the anthropics/skills repository, covers both. It checks for an empty list first and returns "No users found matching '<query>'". Otherwise it branches on the `response_format` input.

Markdown output begins with a heading, then a `Found {total} users (showing {len(users)})` line, then a `## name (id)` section for each user with the email and, when present, the team. JSON output is built this way:

```python
response = {
    "total": total,
    "count": len(users),
    "offset": params.offset,
    "users": users
}
return json.dumps(response, indent=2)
```

Markdown is the default in the example, so the agency's scripts set `response_format` to `"json"`.